**Three ways to check a plugin command's inputs first**

Before a Claude Code plugin command processes its inputs, those inputs should be checked, and there are three listed ways to do it: a bash check built on `grep` or `test`, a check written inline in the prompt, or a check performed by a script. That guidance and the list of three approaches come from the Input Validation pattern in `plugin-features-reference.md`, part of the plugin-dev plugin's command-development skill in the anthropics/claude-plugins-official repository.